Claude Tag read-only mode, which an organization owner can turn on, stops most changes made outside Terraform, and it doesn't block the Anthropic Terraform provider. It is useful because the next apply reverts edits made in claude.ai or Slack to `enabled`, `instructions`, `model`, `environment_id`, and `guest_policy`. A setting declared in the configuration is restored, and an omitted one is cleared. Terraform manages Claude Tag through a beta API available only to Claude Enterprise organizations.